A game studio's repository holds a bug-report agent, and also a Claude Code plugin that another team maintains. A developer types `ant apply .` to sync the bug-report agent to Claude Managed Agents, Anthropic's hosted agent service, and ends up with several agents and skills he has never read.

The cause is the argument. When the `ant` CLI is given `.` or any directory, it walks that directory and creates whatever looks like a resource. A Claude Code plugin's `agents/*.md` and `skills/*/SKILL.md` files match, so they get created alongside the intended agent.

He should list the exact definition files to sync:

```sh
ant apply --dry-run -v agents/bug-reports.md environments/bug-reports.yaml
ant apply agents/bug-reports.md environments/bug-reports.yaml
```

The first line prints the full plan without changing anything, so he can check that only his two files appear before the second line creates them.